# Interpreting an old `last_checked_at` on an active Amazon S3 bucket

An engineer on Claude Platform inspects a customer-owned Amazon S3 bucket used with Enterprise Frontier Safeguards (EFS, in beta). The Python SDK call goes through the Admin API and authenticates with the credentials used when setting up customer-owned storage:

```python
client = anthropic.Anthropic()

storage = client.beta.organization.external_storage.retrieve(
    "estrg_01SDCCSbTxrXDpWc1phhtcfK"
)

print(f"status: {storage.status.type}")
```

The output is `status: active`. Within `status`, `healthy` is `true` and `last_checked_at` is three days old.

**What the fields mean.** These two fields accompany the `available`, `active`, and `draining` types. `healthy` gives the outcome of the latest check, and `last_checked_at` gives its time. Here they say only that the bucket passed three days ago. Had `healthy` been `false` on this `active` bucket, or on an `available` one, the Claude Console would show **Failed last check**.

**How a daily check can leave an old date.** Three events write the fields: activation of the bucket, passing Anthropic's check before the bucket is attached as `safeguards_storage`, and, on Claude Platform, a daily check that reaches a result. When a day's check reaches no result, both values carry over. The Console behaves the same way, keeping the status and last-checked time after an inconclusive check.

**What remains unknown.** The bucket may be working, or it may have stopped since the last conclusive check. `healthy` would read `true` in either case, which is why these fields aren't enough on their own.

**How to find out.** The engineer sends requests and looks in the bucket for new objects under `slab/` or `safeguards-data/slab/`. Watching those prefixes while requests are being sent is the way to notice a failure.